While building a conference registration tool in PHP, a developer attaches several rules to the attendee fields that Claude fills in. Before removing duplicate checks from her controller, she wants to know which rules actually reach Anthropic's servers and which stay in her own application.

For Claude's structured outputs, in which responses follow a JSON schema, the Anthropic PHP SDK splits the arguments of its `#[Constrained]` attribute into two groups. The API-enforced group is sent in the schema and has five members: `description`, `format`, `const`, `itemClass` and `minItems`, the last for the values 0 or 1 only.

```php
#[Constrained(format: 'email')]
public string $email;

#[Constrained(itemClass: Address::class, minItems: 1)]
public array $addresses;
```

Both properties above use only API-enforced constraints, with `Address` being another class that implements `StructuredOutputModel`. By contrast, `minimum`, `maximum`, `multipleOf`, `minLength` and `maxLength` are stripped from the sent schema and checked by the SDK.